Users of a trip-planning assistant often close the app and return days later. The developer saves only the visible chat text, then rebuilds the system prompt from today's template when someone comes back. Some reopened chats get a 400 error.

On Claude API models with preserved thinking, including Claude Haiku 5.5, resuming is simply the next request in the conversation. It faces the same prefix check, and can fail when content ahead of a thinking block has changed. The values of `system`, `tools`, and the earlier `messages` must therefore match what they were before the break.

The fix is in storage. Persist each request's contents as sent and each response as received, including the whole `content` array with any thinking blocks whose text is empty. On resume, replay exactly those values and append the traveler's new message at the end.